A birdwatching field-guide assistant stores a long species reference in the Claude API's prompt cache. The first request that loads the reference uses a visible chunk of input capacity, while later questions that reuse it barely register. The developer suspects a metering bug.

Nothing is broken. The default input tokens per minute (ITPM) limit is cache-aware, and three usage fields are treated differently:

- `input_tokens`, the tokens after the last cache breakpoint, count toward ITPM.
- `cache_creation_input_tokens`, the tokens being written to the cache, count toward ITPM.
- `cache_read_input_tokens`, the tokens read from the cache, do not count.

Loading the reference is a cache write and uses ITPM capacity; reusing it is a cache read and uses none. To track consumption, the app should add only `input_tokens` and `cache_creation_input_tokens`.